Amazon Bedrock (bedrock-runtime) names Claude Opus 5.6 differently from every other platform that offers it. The Bedrock model ID adds a `global.anthropic.` prefix:

```text
global.anthropic.claude-opus-5-6
```

The Claude API, Microsoft Foundry, Claude Platform on AWS, and Claude Models on Google Cloud (both the Google managed and the Anthropic managed versions) all take the unprefixed form:

```text
claude-opus-5-6
```